Work that splits cleanly into parallel pieces can go faster when it is delegated to subagents, but those subagents may end up responsible for much of the session's bill. Checking the default model that subagents use is therefore part of setting up such a system. For the coordinating position, early testers reported good results with Claude Fable 5.2 planning the work and orchestrating other models.